To have Claude Code spend count toward a Claude Enterprise project and keep that choice for a folder, a terminal user passes the project's ID or URL to the `/project` command and adds `--save`:

```
/project PROJECT_ID --save
```

Without `--save`, the project applies only until the next restart. This needs Claude Code 2.1.345 or later and a sign-in with the user's Claude account on their own computer. Where an admin has already chosen the project through `attributionProject`, the command can't override it.